After six rounds, a football match-recap writer on the Claude API has small leftovers: one wrong substitution time, one misspelled stadium, one overlong headline. The developer considers rewriting half the prompt so that the score will at least move.

Padding a change until it registers is the wrong response in eval hill-climbing, the loop of changing an app and rerunning a fixed eval. A fix can gain at most what its failing cases currently lose. When no single behavior loses enough to clear the noise floor, the amount the score moves by chance, the loop treats the situation as a stall. The developer categorizes the remaining failures right away and puts more reps or more cases on the table in that round's status message, because those are what lower the floor.